**Q: Can I stop developers from running their own Claude Code hooks so only the ones IT rolls out are executed?**

Yes. Claude Code has a Boolean setting named `allowManagedHooksOnly` that restricts hook execution to the hooks your organization deploys. Its scope is managed settings only, meaning the settings an organization deploys, so it doesn't belong in a user, project, or local `settings.json`. In `managed-settings.json` it looks like this:

```json
{
  "allowManagedHooksOnly": true
}
```

The key is unset by default. While it is unset, or set to `false`, Claude Code runs hooks from every settings scope and from every plugin. With `true`, managed hooks still run, as do Agent SDK hooks and hooks from plugins your managed settings force-enable.